Fatima's team has standardized on Opus 4.6 in Claude Code through Amazon Bedrock, and she is refactoring a monorepo too big for her current session. A friend on Opus 4.8 and the latest Claude Code gets far more room without changing anything, so she wonders what she is missing.

On the Amazon Bedrock Invoke API, Opus 4.6 and Sonnet 4.6 reach the 1M token context window when their `[1m]` variant is selected. Fatima has two routes. She can run `/setup-bedrock` to reopen the setup wizard, which offers a 1M context option when it pins either model. If her model was pinned manually, she appends `[1m]` to the model ID.

Her friend needs no suffix because Opus 4.7 and later have run with the 1M window by default on the Invoke API since Claude Code v2.1.287.